Key Relationships & Ecosystem is section 5 of the Sales / Business Development tear sheet, a briefing template in the tear-sheet skill of the S&P Global plugin (GitHub repository anthropics/financial-services). It consists of four labeled lists: Customers, Vendors / Technology, Partners and Competitors. Each list holds 3-5 names, and each name comes with a one-line descriptor. When relationship data isn't available for the company, the skill tells Claude to write "Relationship data not available" and move on.